**Q: We added a Claude Tag connector for our data warehouse. I figured each person only gets results their own warehouse permissions allow. Is that how it works?**

That's not how connectors work. A Claude Tag connector's credential belongs to the agent identity, meaning Claude's own service account, and everyone in the channels where the connector applies shares it. Any member of one of those channels can ask Claude to act with that credential.

In practice, whatever the connected warehouse account can read or write is available to every member of those channels, including someone who has no warehouse login. Choose the connected account's permissions, and the channels where the connector applies, with the full membership of those channels in mind.